Respect for privacy and for user consent is what the plugin-dev plugin's command-development skill asks of an ethical Claude Code slash command distributed through a marketplace. Reasonable speed and efficient use of resources are what it asks of a performant one. These two items, Ethical and Performant, finish the five Quality Standards in the skill's `marketplace-considerations.md` reference file.